Windsor.ai for CRM is a plugin listed in the Claude marketplace. It lets a user report on a customer relationship management (CRM) system and update it from Claude, with the work going through Windsor.ai. The plugin covers six CRM products: HubSpot, Salesforce, Pipedrive, GoHighLevel, Zoho CRM and ActiveCampaign. Its marketplace listing opens with the words "Report on and update your CRM from Claude through Windsor.ai" and carries an "Add to Claude" link.